**Anatomy of an address: `https://echo.<your-tunnel-domain>/mcp`**

Claude uses this URL to reach the sample server in the MCP tunnels quickstart, even though no public port has anything listening on it. Giving Claude that kind of reach to a private MCP server is the purpose of MCP tunnels on Claude Platform. They are in research preview, with access requested at https://claude.com/form/mcp-tunnels.

Behind the URL are three containers. Two of them, the proxy and cloudflared, make up the tunnel stack. The third, `hello-mcp`, is the MCP server, which runs alongside the stack and is not counted as part of it.

The proxy's whole configuration, `config/mcp-proxy.yaml`, contains both variable parts of the hostname:

```yaml
listen_addr: ":8080"
tunnel_domain: ${TUNNEL_DOMAIN}
tls:
  cert_file: /data/tls.crt
  key_file: /data/tls.key
routes:
  echo: http://hello-mcp:9000
```

`tunnel_domain` holds the tunnel's domain, which the shell fills in when the file is written. The word `echo` appears as the single entry under `routes`, pointing at port 9000 on `hello-mcp`. The `mcp-proxy` container sees this four-key file at `/etc/mcp-gateway/config.yaml`, mounted read-only.

Port 9000 is set in the Python sample, `hello_server.py`:

```python
from mcp.server import MCPServer

mcp = MCPServer("hello-server")


@mcp.tool()
def hello(name: str = "world") -> str:
    """Say hello to someone."""
    return f"Hello, {name}!"


if __name__ == "__main__":
    mcp.run(transport="streamable-http", host="0.0.0.0", port=9000, stateless_http=True)
```

The server calls itself `hello-server` and offers one tool, `hello`. When its container starts, it runs `pip install --quiet mcp` and then the script.